**Q: I keep seeing Softr among the Claude integrations. What kind of product is it?**

Softr is an AI app builder. Its listing in the Claude marketplace describes it as a product that turns your data into apps, portals and automations, and gives it the tagline "Build internal tools, workflows and databases all in one platform." Those three areas line up with what the Softr connector for Claude handles: databases that hold tables and records, applications built on top of that data, and workflows that automate multi-step processes. The connector is the piece that links Claude to your Softr workspace so Claude can build in it for you.